Sending no API key, or a key type the Claude Compliance API does not accept, can look the same as calling a path that does not exist. Even a list endpoint such as `GET /v1/compliance/activities` responds with a 404 whose whole message is `Not found`. Read that message differently when it comes from the Security posture endpoint, where it has other causes and does not indicate failed authentication.